During a pub quiz, the host's scoring assistant gets a question every minute or two and reuses the answer booklet reliably. The same app's post-event recap mode writes long summaries, and the following request often starts many minutes later and finds nothing to reuse.

Both results follow from the cache lifetime (TTL) in prompt caching on the Claude Messages API. By default the minimum TTL is 5 minutes, and each use of the cached content refreshes it. Steady quiz traffic therefore keeps the booklet's entry alive on the default.

Recap mode is a case for the 1-hour cache TTL, which Anthropic offers when 5 minutes is too short, for instance when responses are long and the next request might not start until the lifetime has run out. The longer lifetime costs more to write: 2x base input tokens, compared with 25 percent above base for the 5-minute TTL.